**Q: At what point does launch-your-agent ask how I'll judge the agent's work, and how detailed does my answer need to be?**

That is Q2 of the launch-your-agent skill's interview, about what "done" looks like. It comes only after the job is understood, under a step named "Outcome & evals". The answer maps to the Claude Managed Agents Outcome: a `description` of the task, a markdown rubric of per-criterion checks, and `max_iterations`.

The skill calls for 3–6 explicit criteria, each independently gradeable, because vague criteria lead to noisy grading. "A useful summary" gets pushed toward "a markdown file with the 5 most important items, each with a link and one line of why". If you have a known-good past example, the rubric is derived from what makes it good.